On December 8, 2026, Anthropic launched two plugins for Claude, its AI product, built in partnership with Intuit: QuickBooks in Claude and Intuit Accountant Suite. Both are aimed at small business bookkeeping. The intended users are small business owners and the accountants who serve them, and each group has its own plugin.